**Managing API Connectors in Zoom CRC**

Listing the API Connectors in Zoom's Conference Room Connector (CRC) requires `crc:read:list_apiconnectors`, a scope whose resource name differs from the one used for a single connector. Fetching one connector uses `crc:read:apiconnector`, creating one uses `crc:write:apiconnector`, modifying one uses `crc:update:apiconnector`, and removing one uses `crc:delete:apiconnector`. Every one of these takes a final `:admin` or `:master`. The mappings come from the API Connector table in the Zoom plugin's `granular-scopes.md` reference.